**Migrating a Claude API worker from Container Apps to AKS. Does anything about its Entra token change?**

The lifetime changes; the claim shape does not. On Container Apps the worker uses a managed identity token, which carries up to 24 hours between `iat` (issued at) and `exp` (expiry). On Azure Kubernetes Service (AKS) with Entra Workload Identity, the token comes from a `client_credentials` exchange and defaults to a random window of 60 to 90 minutes. A tenant token-lifetime policy or Continuous Access Evaluation can extend that window. The difference matters for `max_jwt_lifetime_seconds` on your Anthropic federation issuer: `7500` covers the default AKS lifetime, while managed identity workloads need `86400`, a value that covers both paths.